**The catch-all arm on `&call.evaluated_permission` (Managed Agents, Rust SDK)**

A `match &call.evaluated_permission` for an `AgentCustomToolUse` event in Claude Managed Agents (beta) needs a final arm after `Allow`, `Ask` and `Deny`. That arm catches `None` and any unrecognized value, and it does not run the tool. Returning an error from it ends the Rust client's loop, while the session itself stays open.

```rust
other => {
    let problem = format!("Not running {}: its permission is {other:?}", call.id);
    return Err(anthropic::Error::other(problem)); // the session stays open
}
```